**Q: Our proxy sits in front of a self-hosted Claude apps gateway and wants an expiring token in a custom header. How do I get Claude Code to attach it?**

Set the `customHeadersHelper` settings key in Claude Code to the path of a script that prints the header. Because the token is short-lived, Claude Code reruns the script to refresh it. The developer's machine needs Claude Code v2.1.341 or later. This setup addresses the proxy in front of the Claude apps gateway, the self-hosted service that sits between Claude Code clients and your model provider. One limit matters before rollout: Claude Desktop sessions connected through `bootstrapUrl` don't send the header, so a proxy that insists on it blocks those sessions.